**Limits of the dual-translation stress test**

The dual-translation stress test in step 2 of Anthropic's process for code migrations with Claude Code compares two agents' translations in order to improve the rules. It works only for structure-preserving migrations, where two translations of the same file are comparable line by line. If the rulebook is a redesign, as Mike Krieger's was, the equivalent test is to attack the design document directly with adversarial reviewers and then validate it with a disposable end-to-end run. In either case the translated files are thrown out, because the goal is to refine the rules, not make incremental progress.